At the end of each day, Yuki reopens her Claude Code conversation, types a request for a recap, and copies the reply into the team's standup notes by hand. She would like a script to fetch that recap for her.

An existing session can be queried from a script by passing its session ID to `claude -p --resume`. That sends a follow-up prompt to the saved conversation, and `--output-format json` makes the response structured so that a tool like `jq` can read it:

```bash
claude -p --resume <session-id> --output-format json "summarize what we changed" | jq -r '.result'
```

The `jq` filter prints only the answer. One exception: if the ID belongs to a background session that is still running, piped output or `--output-format json` makes Claude Code send nothing, print how to open or stop that session, and exit with status 1.